A release manager has moved keyboard focus with Ctrl+X Tab to the small form that a mod draws over the Claude Code prompt. It holds a text field, a list of choices and a button, and he wants to complete it from the keyboard.

The form is in the band above the prompt, and six keybinding actions operate it. Tab (`abovePrompt:next`) focuses the next control, and Shift+Tab (`abovePrompt:previous`) focuses the previous one. When a select has focus, Down (`abovePrompt:highlightNext`) and Up (`abovePrompt:highlightPrevious`) highlight the next or previous option.

Enter runs `abovePrompt:press`, whose effect depends on the control: it presses the focused button, submits the focused input field, or picks the highlighted option in a select. Escape (`abovePrompt:leave`) returns keyboard focus to the prompt. All six keys are defaults that he can change through `/keybindings`.